Ingrid's provisioning job timed out while adding permissions to a custom role in her company's Claude organization, so she ran it again. The activity history now shows the same permissions being added twice, and she wonders whether something broke.

The repeats are expected. In the Claude Compliance API feed, `GET /v1/compliance/activities`, `rbac_role_permission_added` records that a permission was added to an RBAC (role-based access control) custom role. A request records one activity per permission it asks to add, including any that the role already had, so a retry still leaves a complete audit record.

Each activity carries `role_id`, `action` (the action permitted on the resource), `resource_id` and `resource_type` (the type of resource the permission applies to). To count distinct permissions, Ingrid groups the records by those four fields instead of counting rows.